The your-materials skill in Recruiter BFF, a job search plugin in the Claude marketplace, improves the user's job-search materials in the user's own voice. It covers resume bullets and the resume summary, the LinkedIn headline and About section, and written application answers. The skill is used when the user says something like "review my resume."